# Questions and answers: changeovers and missing data in reschedule proposals

These answers cover the daily-production-report skill in Anthropic's Claude for Manufacturing plugin, following its reference file `reschedule-scope.md`. A reschedule proposal is the skill's suggestion to move a job in the shop schedule.

**How specific must the move be?**
It has to say which job moves, from where and to where. It also has to give the changeover that the move implies, which means what the receiving cell was running before and what switching it costs.

**Can a proposal skip the changeover?**
The file says: "A move that reads as free because nobody named the changeover is not a checked move." If the cost genuinely can't be estimated, the proposal states that explicitly and does not silently drop it. The file classes this as degradation, not omission.

**Which data does a proposal rely on?**
It relies on the schedule export and on changeover or routing data. A plant that supplies the schedule export and routing data gets a fully traced move.

**What if only the schedule export is there?**
A move is still proposed. It carries a statement that changeover time was not accounted for.

**What if both inputs are absent?**
The report describes the exception and its impact on commitments, and it proposes no move. It also explains why: the move was not proposed because the schedule data was not available. The file singles this out as the important case.

**Why not just leave the proposal out quietly?**
A silent omission reads as "nothing needed to move." The rule against it draws on `absent-is-not-zero.md`, a file in the plugin's `shared` folder.